**`total_requests`, `total_prompt_tokens` and `total_completion_tokens`**

These three fields of the spend report CSV, exported from Analytics on Claude Team and Enterprise plans, measure volume. `total_requests` counts individual API calls made to Claude, and each time an app or user sends a message and gets a response counts as one. `total_prompt_tokens` counts tokens consumed by the input side of requests, including system prompts, conversation history, user messages and tool definitions. `total_completion_tokens` counts tokens Claude generated when responding, extended thinking tokens included.